**Q: Our frontend and backend folders each have their own CLAUDE.md. I'm assuming `/code-review` won't hold backend files to the frontend's rules. Is that so?**

Yes, provided the two folders sit side by side and one isn't inside the other. In the code-review plugin from anthropics/claude-plugins-official, `/code-review` gives its two CLAUDE.md compliance agents this instruction: "When evaluating CLAUDE.md compliance for a file, you should only consider CLAUDE.md files that share a file path with the file or parents." A backend file is therefore evaluated against the CLAUDE.md guideline files along its own path, including those in parent directories such as the repository root. The CLAUDE.md in the neighboring frontend folder is not on that path, so the agents are told to leave it out for that file.